**How do I get an iPhone Duo to appear in the Claude Code Desktop simulator pane?**

*New to this. I've updated everything, but how do I actually open that device?*

There are two ways in the iOS Simulator pane (public beta, macOS). You can name the device when you ask Claude to run your app:

```text
Run the app on the iPhone Duo simulator and check the settings screen closed, half open, and open.
```

Alternatively, switch the pane to the iPhone Duo yourself. When the device list contains no iPhone Duo yet, go to the end of that list, select **Add simulator…**, and pick an iPhone Duo device type. This assumes Claude Desktop v4.29.0 or later and Xcode 27.1 or later with its iOS simulator runtime.